**Q: I keep seeing "fakechat" mentioned alongside Claude Code plugins. What is it actually for?**

fakechat is a Claude Code plugin in the `claude-plugins-official` marketplace. It gives you a simple browser UI for testing the channel contract without an external service. You open a page in your browser and type, your messages go to your running Claude Code session, and the assistant's replies come back in-thread.

It belongs to the same group as Anthropic's other channel plugins, Discord, iMessage and Telegram, but its purpose is testing: you can try the round trip of a message going in and a reply coming out using only the browser page. Its README calls it "a dev tool, not a messaging bridge."